The head of litigation at a trucking company has a stack of claim letters and one afternoon. She doesn't want hedged paragraphs; she wants to know which letters deserve her attention first.

The `/demand-received` skill in the litigation-legal plugin of Anthropic's claude-for-legal repository closes its merit assessment with a triage rating on a four-level scale: substantial merit, debatable, weak, or frivolous. The rating follows a structured read of the facts, legal basis, each side's strength, damages and leverage, and it is not a legal opinion.

The skill also sets the tone of that rating. It instructs Claude: "Be blunt. The user is triaging, not writing the brief." Running `/demand-received` on each letter is meant to give her one of the four ratings per demand, which she can use to order the stack for her own review.